**A 400 error from the fallback model after a Claude refusal**

A retry that fails with a 400 error may be carrying a `speed` or effort level that the new model doesn't support. Such values aren't corrected automatically, and the fix is to specify suitable ones in the fallback entry for that model. Only `thinking: {"type": "between_tools"}` gets converted: it goes out as `disabled` except where the entry's own `thinking` applies. This is how the beta client-side refusal fallback middleware in the Claude SDKs treats settings.